`period_to_date_spend` is the `BetaSpendSummary` field, in the Claude API's beta organization API, that reports a member's spend so far in the current period. The value is a non-negative decimal string in the minor unit of `currency`, cents for USD. Because metered usage is not rounded to whole cents, it may carry up to three decimal places. When the spend reading is temporarily unavailable, the field reads `"0"`.

```json
"period_to_date_spend": "12050.5"
```